A recipe app turns pasted blog posts into ingredient lists using Claude Sonnet 5.5. Its developer saw a slow first response and began sketching a home-made store for whatever preparation the JSON format needs.

Nothing has to be built. Structured outputs, which hold Claude's response to a JSON schema, include automatic caching. On Claude 5.5 and earlier models (Claude Mythos Preview and all versions numbered 5.5 or lower), the Claude API compiles the schema into a grammar and keeps it for 24 hours from last use. Subsequent requests with the same schema are much faster.

Because the clock runs from the most recent use, a schema that the recipe app sends every few hours stays cached. If more than 24 hours pass with no request using it, the developer should expect compilation latency again. The app only needs to keep sending the same schema.